The "Common Room Signal Types — Interpretation Guide", a reference file in the Common Room plugin's account-research skill, states its second interpretation principle as "Signal clusters > single signals." A cluster here means multiple account signals that point in the same direction. The guide holds that such a group is much stronger than any individual signal taken alone.